**Telling an MCP host that a tool only reads outside data**

A host may choose to skip the per-call confirmation for tools that merely read data, such as `get_alerts` and `get_forecast`, which fetch from the outside National Weather Service API. A Python Model Context Protocol (MCP) server signals this with four hints, wrapped in a `ToolAnnotations` object from `mcp.types` (SDK 2.4.0 or higher):

```python
ToolAnnotations(
    read_only_hint=True,
    destructive_hint=False,
    idempotent_hint=True,
    open_world_hint=True,
)
```

These values guarantee nothing about what the tool really does. Hosts should depend on them only when the server is a trusted one.